**Q: I'm new to HubSpot and curious how the small-business plugin's lead-triage skill can tell whether a lead is actually interested in us. What is it looking at?**

Anthropic's lead-triage skill reads engagement from four HubSpot contact fields. `hs_sales_email_last_replied` gives the reply signal. `hs_email_open` gives the email open count, which the skill uses only if it falls within 30 days. `hs_analytics_last_visit_timestamp` shows a visit to your site. `num_contacted_notes` measures outreach volume, meaning how much the lead has been contacted.

A fifth field, `createdate`, feeds a different part of the score. The skill uses it to work out the lead's age, which counts toward the urgency score rather than the engagement score.